`new MantleClient(awsRegion: 'us-east-1')` creates a PHP SDK client that sends Messages API requests to Claude in Amazon Bedrock on the `bedrock-mantle` endpoint. The class lives in the `Anthropic\Bedrock` namespace, and `awsRegion` names the AWS region. Requests go through `$client->messages->create()`, whose named arguments include `model`, `maxTokens` and `messages`. This call addresses Claude Opus 5.5 by its Bedrock model ID:

```php
use Anthropic\Bedrock\MantleClient;

$client = new MantleClient(awsRegion: 'us-east-1');

$message = $client->messages->create(
    model: 'anthropic.claude-opus-5-5',
    maxTokens: 1024,
    messages: [
        ['role' => 'user', 'content' => 'Hello, Claude'],
    ],
);
```